The finance manager of a trading desk has to explain what the desk made or lost on its sales and whether the underlying records are complete. The TRES Finance Realized Gains & Losses report (`EXTENDED_RAW_TRANSACTIONS`) has four tabs: Summary Per Year, Summary Per Asset, Summary per Tx Activity and `raw_data`. Summary per Tx Activity breaks results down by classification, such as trade, transfer or fee. For `raw_data`, the playbook of `tres-report-analyzer`, a skill in the TRES Finance plugin for Claude Code, tells Claude to report the total transaction count and date range covered, the largest single transaction by fiat value, and total realized gains versus losses. Two further counts speak to completeness: transactions missing cost basis data and unclassified transactions.